**Getting a usable tool from a conversation**

Asking Claude for a calculator, a planner or some other small tool results in something the person can use on the spot, opened next to the chat. Claude calls this an interactive artifact. It belongs to the wider category of artifacts, meaning finished work products created within a conversation. Some artifact types, such as designs, decks and docs, have dedicated editors, and the interactive type covers whatever falls outside them. For Enterprise organizations, availability of each type is set by an Owner.